Console logs are a core capability of Claude in Chrome, the extension that lets Claude work with websites in Google Chrome on paid plans (Pro, Max, Ultra, Team, and Enterprise). With this capability, Claude can read browser console output, including errors, network requests, and DOM state. It is aimed at developers, who can use it to identify and debug issues without leaving the browser.